**Q: After comparing fingerprints, one certificate authority on our tunnel's page matches none of our installs. Is this a security incident or just leftovers?**

It could be either, so check in order. For a Claude Enterprise MCP tunnel, work with an Owner through the procedure for revoking an unused certificate. That procedure starts by ruling out an old certificate authority (CA) that one of your installs still serves.

If the CA is still unexplained after that check, also follow the response to a compromised MCP tunnel. This holds even when the Owner has revoked the CA, because revoking it doesn't replace that response.